**I memorized Claude's per-model cost numbers a while ago. Fine to size a saving from memory?**

No, look them up again. Per-model figures change with each model release, so what you remember may describe an earlier lineup. Before sizing any saving on the Claude API, fetch Anthropic's Pricing page and its Cost Optimization page. The claude-api skill's `cost-optimize` workflow treats that fetch as a required step rather than background reading, and its cost guide leaves most per-model figures unstated because they live on those pages. The precedence rule is simple: where a fetched page differs from a measured figure quoted in the skill's cost guide, the page wins.